Dmitri, a release engineer, is writing instructions for a Claude Code slash command. Colleagues will type a word or two after the command, and he can't see how his instructions, written in advance, can refer to whatever they type.

The example-command skill in the example-plugin of Anthropic's anthropics/claude-plugins-official repository shows the way. The body of its `SKILL.md`, the Markdown that follows the frontmatter settings block, uses the placeholder `$ARGUMENTS` to stand for the arguments the user invoked the skill with. It appears under an Arguments heading:

```
## Arguments

The user invoked this with: $ARGUMENTS
```

In the usage example `/example-command my-argument`, the argument that the placeholder stands for is `my-argument`. Dmitri can copy the line "The user invoked this with: $ARGUMENTS" into the body of his own skill file, above the instructions that explain what to do with the input.